A restaurant group runs several brands as linked Claude Enterprise organizations under one parent. Its developer wants the security checklist for the whole group, so she sends the parent's own ID and gets a 404.

The Compliance API's Security posture endpoint reads one linked organization per call, and naming the parent returns 404 `not_found_error`. The same error comes back when `organization_id` is not a UUID, names no organization, names a deleted one, belongs to another parent, or lies outside what a single-organization key covers.

She takes each brand's `uuid` from List organizations and calls once per brand with a key for the parent organization, which can name any linked organization:

```bash
curl --fail-with-body -sS \
  "https://api.anthropic.com/v1/compliance/organizations/91012d09-e48b-438e-a489-1bebfd8fa6f9/security_posture" \
  -H "x-api-key: $ANTHROPIC_COMPLIANCE_ACCESS_KEY" \
  -H "anthropic-version: 2026-10-21"
```